Adjusting only the lifetime of agent tokens, or only the key set URL, is enough to commit a self-hosted Claude Managed Agents server to two further requirements. One is an `https://` URL for the tokens' `iss` claim, set in `agent_identity.issuer`. The other is a single signing key location, chosen from `key_file`, `key_secret`, and `kms_key`; zero or two won't do. The reason is that agent identity switches on as soon as any of its settings is present.